**The host web API in Claude Code's `/ship` and `/steward`**

On GitLab, Bitbucket, and Azure DevOps, the host's web API is the channel through which Claude Code reads and writes when you run `/ship` or `/steward`, the commands that help get a pull request ready to merge. Claude Code can send that API one of your existing credentials: the token or password that git keeps for the repository's HTTPS address, or your `glab` token. An SSH remote doesn't prevent this. The exception is a limited watch, one form of the watch, which is Claude's ongoing work on the pull request.